On launch morning at a travel agency, agents log in through a popup, but the Zoom Contact Center panel embedded in the booking site stays signed out. The site's web engineer needs an order of checks. For Smart Embed login and origin problems, the Contact Center reference in the Zoom plugin, a partner-built Claude plugin, advises four. First, verify that the allowed domain configuration exactly matches the production origin. Second, validate how `origin` is used and what the code assumes about the `postMessage` contract. Third, check iframe, sandbox and CSP (Content Security Policy) restrictions in the hosted environment. Fourth, reproduce the issue on a minimal page that holds only the embed. That last step isolates app-layer interference: if the bare page works, the engineer has reason to look at the rest of the booking site's code.